**How a webhook becomes a running session on a self-hosted worker**

Self-hosted workers for Claude Managed Agents are in beta on the Claude API and Claude Platform on AWS. A worker is the process on your infrastructure that claims work items from a queue and runs the tool calls of their sessions. It can poll continuously, or it can wake on a webhook, which avoids an idle poller but requires an endpoint that Anthropic can reach.

The webhook path begins in the Claude Console, where you define an endpoint for the `session.status_run_started` event. When the event fires, your handler drains the queue, handing over each item that it claims.

The receiving method has a spelling per SDK, as does the argument carrying the item's secret:

- Python uses `handle_item()` with `work_secret`.
- TypeScript uses `handleItem()` with `workSecret`.
- Go uses `HandleItem()` with `WorkSecret`.

In all three, the method downloads skills, runs tool calls, posts results and returns. It needs the secret to mount memory stores. The handler must supply it because the handler did the claiming; a worker polling with `run()`, or `Run()` in Go, has it without that step.

A handler that calls this method in process has a consequence for files. Two deliveries arriving close together have their items run concurrently in one process, so both sessions use the same filesystem, including the `/workspace` working directory and `/mnt/memory`. Sessions that attach the same memory store call for isolation planning.